**Trying to trace Claude spend across two Google Cloud projects that use different offerings. Where should each charge show up?**

Look at your Google Cloud bill for both, because charges for both Claude offerings on Google Cloud appear there. The billing route is what differs. Claude Models on Google Cloud (Anthropic managed) is billed through Google Cloud Marketplace, even though Anthropic operates the Claude API behind it. Claude Models on Google Cloud (Google managed) is billed by Google Cloud as Agent Platform usage. For the project on the Anthropic managed offering, trace the Marketplace charges. For the project on the Google managed offering, trace the Agent Platform usage.